**Q: tinyshop's `Store.transaction()`: if it fails, every single thing rolls back, correct?**

Not quite everything. In tinyshop, the sample shop in Anthropic's claude-cookbooks repository, `RULES.md` requires work done inside `Store.transaction()` to be all or nothing: when it fails, every table is as it was before. The metrics counters are the one exception to that rollback.

That requirement is rule 15, under the "Stock" heading. Rule 14 says stock never goes below zero and that cancelling an order gives back what it had reserved. Rule 16 covers persistence: saving the store and loading it gives the same shop, and whatever worked before works after.